Text can be removed from the history of a Claude Managed Agents memory store (public beta) without losing the record of who acted and when. The historical snapshot, a `memver_...` memory version, stays in place with its actor and timestamps. What disappears is the body and its descriptors: `content`, the hash in `content_sha256`, the size in `content_size_bytes`, and the file's `path`. Nothing else on the version is cleared. This operation is called redaction.